**"Learn to work agentically" in AI Fluency for Scientists (beta)**

"Learn to work agentically" is a section of the Claude Academy course AI Fluency for Scientists (beta). It starts from a limit of chat: you direct every step, so the AI saves you time only while you are there. The lessons show how to hand over a whole workflow and how to know whether the result is trustworthy. Learners finish with a tested skill that does part of their work the way they would, plus an agent that reports on their field every week.